**What does a bare tool definition look like with the Claude Go SDK? I'm writing the loop myself, and every example I find generates the schema from a struct.**

Those examples use the beta tool runner, which builds schemas from `jsonschema` tags. For a manual loop in `github.com/anthropics/anthropic-sdk-go/v2`, you describe the tool directly as an `anthropic.ToolParam`. It takes a `Name`, a `Description` wrapped in `anthropic.String(...)`, and an `InputSchema` of type `anthropic.ToolInputSchemaParam`. The schema's `Properties` field is an ordinary `map[string]any` with one entry per argument, so struct tags play no part.

```go
multiplyTool := anthropic.ToolParam{
    Name:        "multiply",
    Description: anthropic.String("Multiply two integers"),
    InputSchema: anthropic.ToolInputSchemaParam{
        Properties: map[string]any{
            "a": map[string]any{"type": "integer"},
            "b": map[string]any{"type": "integer"},
        },
    },
}
```